At a video rendering studio, an engineer runs agent jobs on the studio's own machines through a self-hosted Claude Managed Agents environment. He wants a push notification each time a piece of work for those machines appears or changes. He subscribes his HTTPS endpoint to every environment notification on offer, yet nothing arrives while jobs run.

The silence is expected. Managed Agents webhooks, the signed POST requests Anthropic sends when a resource changes state, are not emitted for an environment's self-hosted work items. The environment types describe the environment resource itself: `environment.created`, `environment.updated`, `environment.archived` and `environment.deleted`.

His monitoring therefore can't depend on a webhook per work item. Session activity does have webhook types, so he can subscribe to `session.status_run_started`, `session.status_idled` and `session.status_terminated` under Manage -> Webhooks in the Console, and fetch the session on receipt for its current state.